**Hook script on Windows needs backslashes in `${CLAUDE_PLUGIN_ROOT}`. Options?**

Change the form of the hook. With Git Bash installed, Claude Code runs a shell-form plugin hook through Git Bash by default and passes the path with forward slashes. Two other forms keep native Windows paths such as `C:\Users\you\...`:

* **An exec-form hook.** This form spawns the process directly and takes an `args` array.
* **A PowerShell hook.** Add this setting to the hook:

```json
"shell": "powershell"
```

Either choice gives your script the backslash version of `${CLAUDE_PLUGIN_ROOT}`. If the script has no real dependency on backslashes, you can leave the hook as it is, because Bash builtins, MSYS tools, and native Windows binaries all handle forward slashes.